A greeting-card startup spent weeks tuning number settings on Claude Haiku 4.5 until its verses felt playful enough. Its Messages API requests set `temperature`, `top_p` and `top_k`, and the team is now preparing to move to Claude Haiku 5.5.

Those three fields are the sampling parameters, and requests to Claude Haiku 5.5 should omit all of them. The way to guide Claude Haiku 5.5's behavior is prompting, so the team should delete the fields and state in words the style that it was aiming for:

```json
{
  "model": "claude-haiku-5-5",
  "max_tokens": 16000,
  "messages": [
    {
      "role": "user",
      "content": "Write a playful four-line birthday verse with an unexpected image."
    }
  ]
}
```

Any shared helper code that adds `temperature`, `top_p` or `top_k` to outgoing requests needs the same cleanup before it calls `claude-haiku-5-5`.